**A block on shell commands that isn't blocking**

Wanting to keep Claude Code away from the shell in a teaching repository, an instructor named Daniel wrote a deny rule. On the next launch a warning row appeared below the startup banner:

```text
⚠ Deny rule Bsh matches no tool · check for typos
```

In an interactive session, this row names a deny or ask permission rule whose tool name Claude Code doesn't recognize, repeating the rule as it was written. The rule doesn't apply to the tool that was meant, so Daniel's `Bsh` rule isn't applied to Bash at all.

The fix is to correct the tool name, writing `Bash` in place of `Bsh`. Canonical names are listed in Claude Code's tools reference, and running `/permissions` and selecting the rule shows where it is defined. Before v2.1.305, interactive sessions printed a longer warning on stderr at startup instead of this row.